A report stating what happened, why and who to contact can reach a customer after a cloud cost spike even though nobody requested it. According to Anthropic's case study, such reports remove the need for manual root cause analysis, and they come from Claude watching for cost anomalies automatically. The product that delivers them is Pelanor, a FinOps (cloud cost management) platform that has used models including Claude 3 Opus and Claude 4 Opus.